A `409` conflict error from the Claude Tag API can mean that another caller changed the same setting, or the same Bundle's instructions, while your request was running. It doesn't protect against changes that finished earlier. When two writes arrive one after the other, the later one wins, and because no request takes a precondition, your write replaces whatever changed since your read. The API is in beta and available to Claude Enterprise organizations only.